When clients of a self-hosted Claude Managed Agents server see their event streams close during long quiet periods, the idle limit for those streams may be the cause. The server ends a stream after a set time with no event, 10 minutes by default. An operator can choose a different duration, provided that it's above zero, with `limits.event_stream_idle_timeout`, also available as `CMA_LIMITS__EVENT_STREAM_IDLE_TIMEOUT`.